**Sessions as stateful resources**

A session in Claude Managed Agents (beta) is a stateful resource: its transcript is stored and remains in place until you delete it. Deleting is one of the session operations, alongside retrieving, listing, updating and archiving. Managed Agents is not eligible for ZDR (zero data retention). A single exception exists, which is self-hosted Managed Agents under Legacy ZDR.